`computer_20251124` is a computer use tool that Claude Haiku 5.5 accepts on Amazon Bedrock when the request includes the `computer-use-2025-11-24` beta header. On that platform it is an additional option next to the `computer_toolset_20260801` toolset. Either one can replace `computer_20250124`, the Claude Haiku 4.5 tool that returns a 400 error on Claude Haiku 5.5.